**Q: I gather that in the openshell-policy quickstart my own login goes into the ops container for the reviewer and the demo, but is supposed to stay away from the dispatcher. Have I got that right?**

Yes. In this quickstart from Anthropic's claude-quickstarts repository, commands that call the API with your own credentials need your `ant auth login` profile inside the ops container, where tools run beside the Dockerized NVIDIA OpenShell gateway. Setting `OPS_ANT_PROFILE=1` mounts the profile read-only. The reviewer and the demo are run that way, and the dispatcher is not:

```sh
OPS_ANT_PROFILE=1 scripts/ops make reviewer
OPS_ANT_PROFILE=1 scripts/ops make demo
scripts/ops make dispatcher
```

Never set the variable for the dispatcher, the service that polls the self-hosted environment for work. It runs on the environment key alone.